Untested code is handed from a command to an agent in the `code-quality` sample Claude Code plugin, found in the plugin-structure skill of plugin-dev (anthropics/claude-plugins-official). Once a test run finishes, Claude is instructed to offer new tests for that code through the `test-generator` agent, alongside offers to fix failing tests and to update documentation based on test changes. The earlier steps are identifying the framework, such as Jest, pytest or RSpec, running every test, producing a coverage report and finding what is untested. This sequence is the plugin's `test` command.